# Runbook: the authorization server refused an agent's grant

**Scope.** This runbook covers Claude Managed Agents sessions that reach an MCP server through a `wag` credential. Workload authorization grants (WAG) are in beta and available by request. A grant is a short-lived JWT that Anthropic signs and trades for an access token, so that the agent calls the server under its own identity.

**1. Confirm the diagnosis.** When authentication fails while the session is connecting, a `session.error` event appears and the turn carries on without that server's tools. Read the error type. `mcp_authentication_failed_error` means that a grant or token was refused. `mcp_connection_failed_error` means that the token endpoint was unavailable, which is a different problem.

**2. Skip the validation endpoint.** The endpoint that validates OAuth credentials has no support for the `wag` type, so the session's events are your evidence.

**3. Check the server side.** Verify that your full issuer URL is registered with the authorization server and that the agent has been given access.

**4. Retry.** Another message to the session triggers another attempt. After a refusal, though, Anthropic backs off before it sends the next grant, and opening a new session doesn't avoid the wait.

**5. Replace the credential if you can't wait.** Replacement is the way to request a new token immediately:

- Write down the current values first. Once archived, a `wag` credential holds no value for `scope`, `aud_tenant`, or `issuer`.
- Archive or delete the credential.
- Create a new one.

The same three steps apply when the refusal came from a wrong value inside `auth`, because those fields can't be edited. An update can change only `display_name` and `metadata`.